**How the launch-your-agent interview produces a configuration**

The launch-your-agent skill is a Claude Code skill in the GitHub repository anthropics/launch-your-agent. It helps a technical founder build on Claude Managed Agents (CMA). Among its reference files is `interview.md`, which explains how a short, iterative conversation with the founder becomes a concrete CMA configuration that can be launched. Its companion, `cma-primitives.md`, is the inventory of what can be configured. A primitive here is one of CMA's building blocks, such as an agent, an environment, a vault or a memory store.

The guide calls the interview a mapping exercise and says explicitly that it is not a form. Each answer the founder gives settles one or more primitive decisions. The result is a build sheet, made of `build-sheet.json` and human-readable files, and that sheet fully determines the configuration.

One rule governs the scope of the questioning: "Start from the defaults, build what the job needs." The interviewer looks for what the first version (v0) requires beyond the starting point. Two mistakes are ruled out. The skill should not ask about every primitive, and it should not gatekeep a primitive that the job genuinely needs.

Some decisions end in a plan instead of a build step. The skill's primitive map sends three items to NEXT-DIRECTIONS entries: webhooks, for event-driven runs or unattended monitoring in which the founder's backend subscribes; Dreams, for when memory will grow messy; and self-hosted sandboxes, for compliance or residency needs. "Deferred" has a precise meaning in this skill. The item appears in the Next-directions column of the overview page and does not become an API call that day.